Projects differ in how they manage dependencies, and an agent in a `cloud` environment of Claude Managed Agents (beta) can usually use the tool a repository expects without installing it. A PHP 8.3 application is served by Composer. A Ruby codebase gets RubyGems and Bundler. JavaScript work on Node.js can go through Bun, pnpm, Yarn or npm, while Python work in the Anthropic-managed sandbox can use Poetry, uv or pip.